**Ruby SDK, tool runner mid-loop: if I ask it to compact while tools are still executing, does it cut them off?**

No. The tool runner lets the current turn and its tool calls complete first. It then sends the on-demand compaction request, which asks Claude for a summary of the conversation, and replaces its own history with the message that comes back.

The method on the runner is named per SDK:

- Ruby: `compact_before_next_turn`
- Python: `compact_before_next_turn()`
- TypeScript, Java and PHP: `compactBeforeNextTurn()`
- C# and Go: `CompactBeforeNextTurn()`

One setup step is yours. On-demand compaction is in beta, and the runner doesn't add the beta for you, so create the runner with `compact-2026-09-04`. Deciding when to call the method is also left to your code.